**Q: One of my miniprotein designs got a very confident structure prediction in binder-gauntlet, but it sits on the target in a different pose from the one I designed. High confidence still counts as a pass, right?**

It counts as a failure of the check. The caveats that Anthropic's binder-gauntlet skill supplies for its design dossier, in `references/honest-limits.md`, state: "A design that is confidently predicted in a pose other than the designed one has failed this check even if its confidence is high." The pose is the way the binder is positioned on its target. A strong confidence value does not compensate when the predicted pose differs from the intended one, so your design should be treated as having failed this check.